**The `endpoint.url_validation` event**

`endpoint.url_validation` is the challenge event through which Zoom validates a webhook endpoint, a step that Zoom requires. On receiving it, the server computes an HMAC-SHA256 of `payload.plainToken`, keyed with the webhook secret and encoded as hex. It then replies with JSON holding the original `plainToken` and the hash as `encryptedToken`. The Zoom plugin's testing guide (Anthropic's knowledge-work-plugins repository) gives this handler:

```javascript
app.post('/webhook', (req, res) => {
  if (req.body.event === 'endpoint.url_validation') {
    const hashForValidate = crypto
      .createHmac('sha256', ZOOM_WEBHOOK_SECRET)
      .update(req.body.payload.plainToken)
      .digest('hex');

    return res.json({
      plainToken: req.body.payload.plainToken,
      encryptedToken: hashForValidate
    });
  }
  // Handle actual events
});
```